**When Claude Desktop moves my preview server to another port, how does my server find out which one? I also pass `--port` as an argument.**

The assigned port arrives in the `PORT` environment variable, so have your server read its port from there. That is how a dev server previewed in the Claude Desktop Code tab should pick up the port it was given.

Your flag is handled as well, provided it sits in `runtimeArgs`, the argument array of the server's entry in `.claude/launch.json`. On moving the server to a different port, Claude rewrites a `--port` or `-p` value in `runtimeArgs` so that it matches the new port. Whether a move happens at all depends on the entry's `autoPort` field: with `false`, Claude fails with an error when the port is in use.